**Q: Finance wants model usage split by environment and by session. What can a self-hosted Claude Managed Agents server put on its outgoing calls to make that possible?**

It can fill in headers per call. In `inference.headers`, the file-only map of headers added to every model call, write a value as `{ from: <source> }` instead of a fixed string. With header names of your choosing, the entries look like this:

```yaml
x-env: { from: environment_id }
x-session: { from: session_id }
x-agent: { from: agent_id }
x-call: { from: request_id }
```

`environment_id` gives the ID of the session's environment, `session_id` the ID of the session, and `request_id` the ID of the individual model call. Read `agent_id` with care in your reports: it is the ID of the session's agent, even on calls that a subagent makes.